**Softr connector: application tools**

The Softr connector for Claude lists several tools for applications in Softr, an AI app builder: `create_application`, `create_page`, `add_application_user`, `configure_application_sign_up` and `configure_application_email_sender`. It also lists three code-block tools, which are named `create_vibe_coding_block`, `connect_vibe_coding_block_data_source` and `disconnect_vibe_coding_block_data_source`.